Picking a primitive for a Model Context Protocol (MCP) server starts from the goal. If the aim is a new capability for Claude, the answer is a tool. Where an application needs data for UI elements or context, a resource fits. When users should have a predefined workflow to run, the choice is a prompt. These are high-level guidelines, to be applied to the particular use case.